**`ToolOutputSchemas`**

`ToolOutputSchemas` is a union type in the TypeScript Agent SDK that gathers the tool output types exported from `@anthropic-ai/claude-agent-sdk/sdk-tools`. Among its members are `AgentOutput`, `ArtifactOutput`, `AskUserQuestionOutput`, `BashOutput`, `FileEditOutput`, `FileReadOutput`, `FileWriteOutput`, `GlobOutput`, `GrepOutput`, `McpOutput`, `MonitorOutput`, `NotebookEditOutput`, `ProjectsOutput`, `TodoWriteOutput`, `WebFetchOutput`, `WebSearchOutput` and `WorkflowOutput`. The union also contains the Cron outputs (`CronCreateOutput`, `CronDeleteOutput`, `CronListOutput`), the Task outputs (`TaskCreateOutput`, `TaskGetOutput`, `TaskListOutput`, `TaskStopOutput`, `TaskUpdateOutput`), and the plan mode, worktree and MCP resource outputs.